**Trimming network access to what the job needs**

A restaurant-booking assistant runs scripts that call the company's reservation API, uses an MCP server configured on the agent, and installs a few libraries. The developer gave it the open internet during prototyping and now wants the recommended production setup.

For a cloud environment (the sandbox definition) in Claude Managed Agents, a beta feature under the header `managed-agents-2026-04-01`, the recommendation is `limited` networking with an explicit `allowed_hosts` list. With the Python SDK:

```python
environment = client.beta.environments.create(
    name="api-access",
    config={
        "type": "cloud",
        "networking": {
            "type": "limited",
            "allowed_hosts": ["api.example.com"],
            "allow_mcp_servers": True,
            "allow_package_managers": True,
        },
    },
)
```

The guiding principle is least privilege: grant only the minimum access the agent requires. Both flags are on because this assistant uses both kinds of access. The developer should also audit the allowed hosts regularly, for example when an integration is retired.